Hoping to speed things up, a purchasing coordinator copies an API key from an email and pastes it into the chat during plant setup.

The `onboarding` skill of the Claude for Manufacturing plugin tells Claude never to accept a credential in conversation. API keys and client secrets go into connector settings. When someone pastes one anyway, Claude is to say three things plainly: the credential should be rotated because it has touched the transcript, nothing was done with it, and connector auth happens in Claude's connector settings.

The coordinator's next move is therefore to have that key rotated and to leave authentication to the connector settings. This fits another of the skill's approval gates, under which Claude never connects a tool on the user's behalf and connector auth is always owner-initiated.